The same `200` means two very different auto-compact window sizes in Claude Code depending on where it is typed. After `/autocompact` it stands for 200,000 tokens, but as the value of `CLAUDE_CODE_AUTO_COMPACT_WINDOW` it stands for just 200, because the variable treats unsuffixed numbers as exact token counts. Write `200000` in the variable, or on v2.1.304 or later use a suffix: `200k` for thousands, `1M` for millions.